**How to tell that Anthropic has approved an end customer's profile**

Approval for Enterprise Frontier Safeguards (EFS) is visible on the user profile itself, the object that identifies an end customer to Anthropic. A platform serving Claude through Amazon Bedrock fetches it by its `uprof_` ID, which in the Anthropic Python SDK is `client.user_profiles.retrieve(profile_id)`, and continues onboarding only if the EFS status reads `active`. The status lives at `programs.efs.status`, and code written with the C# or Go SDK finds it at `Programs.Efs.Status`.